Recognizing that a chat message and an email repeat one piece of information is the first step toward merging them. Clues include matching or near-matching text, a shared author or sender, and timestamps on the same or adjacent days. Mentions of the same project name, document or decision also count, as does one item pointing to another with phrases such as "see the doc" or "per the email." These duplicate signals are listed for Claude in knowledge-synthesis, a skill in Anthropic's enterprise-search plugin.